**Terminal output that follows a Managed Agents reply as it arrives**

A command-line tool written in Python can show a Claude Managed Agents reply while the session is still streaming. It walks the content blocks of each message from the agent, keeps the ones whose type is `"text"`, and prints them with flushing on and no trailing newline. The events to handle for this are those of type `agent.message`:

```python
def show_reply(event) -> None:
    if event.type != "agent.message":
        return
    for block in event.content:
        if block.type == "text":
            print(block.text, end="", flush=True)
```